An engineering director asks the company's IP counsel whether other people's patents could block a new device. Later that day a designer reports that a rival's product looks copied, without knowing whether the issue is the name, the artwork, the invention or leaked know-how.

The `ip-legal` plugin in Anthropic's Claude for Legal repository offers two triage agents, each with a stated limit. The FTO (freedom-to-operate) Triager gives a structured first look at potentially blocking patents, and it is triage, not an opinion. The Infringement Triager works across trademark, copyright, patent and trade secret, and it gives factors, not a finding.

```
/ip-legal:fto-triage
/ip-legal:infringement-triage
```

Counsel uses the first for the device and the second for the rival product. Any opinion or finding comes from the attorney, since the plugin's outputs are drafts for review.